**An incomplete file after the memory limit**

A file may be left incomplete, or a lock left in place, once a thread's open scripts pass their memory limit and the server ends one of them. The script's running command is terminated without an opportunity to tidy up, together with the background processes that it launched. An identical result follows when the agent chooses to end a script. This applies to cloud environments in Claude Managed Agents sessions with async tools (beta).